An organization that wants to create the certificate authority (CA) behind its Claude Enterprise MCP tunnel can do so, and it can also choose to issue the server certificate used by the proxy in the deployed tunnel stack. The CA is the required piece and the server certificate is the optional one. This arrangement is called using your own certificates.